One value is left over after a developer fills in the Slack login for a food bank's volunteer coordinator agent: the secret that Slack issued for her app. Her instinct is to type it on the line right after the app's ID.

Claude Managed Agents places it deeper. In an `mcp_oauth` credential, the kind that a vault stores for an OAuth login to an MCP server, the client secret has its own hash named `token_endpoint_auth`. The path runs from `auth` to `refresh` to `token_endpoint_auth`, and that last hash holds a `type` along with the secret:

```ruby
refresh: {
  token_endpoint: "https://slack.com/api/oauth.v2.access",
  client_id: "1234567890.0987654321",
  scope: "channels:read chat:write",
  refresh_token: "xoxe-1-...",
  token_endpoint_auth: {
    type: "client_secret_post",
    client_secret: "abc123..."
  }
}
```

In the Ruby SDK, this `refresh` hash sits inside the `auth:` argument of `client.beta.vaults.credentials.create`.